The **Repository** row of the **New scheduled task** dialog is where you select one or more GitHub repositories for a Claude Code cloud scheduled task to work in. It sits below **Trigger**. If it isn't there, expand **Advanced settings** and look on the **General** tab. Each selected repository is cloned at the start of a run, and Claude puts its changes on branches prefixed with `claude/`. Cloud scheduled tasks, formerly routines, are in research preview.